**Decision guide: does the Zilliz plugin fit a given task?**

Three checks settle whether the Zilliz plugin, which Zilliz makes and which appears in the Claude plugin marketplace on claude.com, is relevant to a piece of work.

**Check 1: Is the work on Zilliz Cloud?** The plugin is described as a management plugin for Zilliz Cloud. A task on that service passes this check.

**Check 2: Does the task fall within a covered area?** Fourteen skills make up the plugin, and its marketplace description names eight areas that they cover. A task can be matched to them as follows:

- Work on the lifecycle of a cluster matches cluster lifecycle.
- A question about how a collection is structured matches collection schema.
- Searching by vector matches vector search, and adjusting an index matches index tuning.
- Loading a large amount of data at once matches bulk import.
- Controlling access by role matches RBAC (role-based access control).
- Keeping copies of data matches backups, and watching how a deployment is running matches monitoring.

As an example, a developer who plans to import data in bulk into Zilliz Cloud and then tune an index has two tasks, and both belong to areas that the plugin's 14 skills cover.

**Check 3: Who made it, and can its source be viewed?** The marketplace entry credits Zilliz as the maker. It also includes a "View source" link under the label "Plugin source", for anyone who wants to look at the plugin before installing it.